**Handover memo: owning the scheduled task export**

You are taking over the job that pulls transcripts of scheduled task runs from the Claude Compliance API for our Claude Enterprise organization. It authenticates with a Compliance Access Key that has the `read:compliance_user_data` scope. Do not swap in an Admin API key (`sk-ant-admin01-...`), because the session endpoints answer one with 403 Forbidden.

**What the job reads.** It calls the remote session list, which covers sessions that run in the cloud. Cloud runs of Cowork scheduled tasks are there. Colleagues who build their Cowork tasks in the unified Claude experience need no special handling, since those runs are returned as well.

**Four limits to remember.**

1. Most runs of Claude Code cloud scheduled tasks never show up in the list. A run that belongs to a project in the new projects experience can.
2. You cannot list, retrieve, or delete tasks, because no Compliance API endpoint does so.
3. The Activity Feed logs nothing when a user creates, edits, or deletes a task.
4. Deleting a task deletes the sessions that its runs started, the Compliance API cannot recover them, and the Activity Feed does not log those deletions.

**The question you will hear most.** Someone will say that their scheduled task is missing from the export. Ask what they put in the scheduled task form. A repository, a GitHub event trigger, or an API trigger, for example, makes it a Claude Code cloud scheduled task, and limit 1 applies.

**Why the job repeats.** Task owners can delete a task whenever they like, so any transcript that we must keep has to be copied out on a regular schedule.